**`chunk_by_section`: splitting Markdown on headers in Python**

`chunk_by_section` is a Python function that performs structure-based chunking, meaning it splits a document along its natural sections. It passes the pattern `r"\n## "` to `re.split`, so a Markdown document is divided at those header markers. The resulting chunks can feed a RAG (Retrieval Augmented Generation) pipeline built with the Claude API. The approach only works when the document structure is guaranteed.

```python
import re

def chunk_by_section(document_text):
    pattern = r"\n## "
    return re.split(pattern, document_text)
```